To get a fleet-maintenance CSV out of an agent, a car-rental company's developer has been telling it to paste the rows into its final message, then cutting them out with a regular expression. Now the fleet team wants an .xlsx workbook, which that trick cannot deliver.

Claude Managed Agents (beta) has a file route for deliverables. The agent writes output files to `/mnt/session/outputs/` inside its sandbox. The application collects them in two steps through the Files API: list files with the session ID as `scope_id`, then download the wanted file by its ID. The parameter is `scopeId` in Java, `scopeID` in PHP and `ScopeID` in C# and Go.

Filtering by `scope_id` requires the `managed-agents-2026-04-01` beta header on the list request itself. Files show up shortly after the agent finishes writing them, so an absent workbook calls for listing again after a short delay.